**I'm new to Zoom Revenue Accelerator and want to load our customer records into it. What kinds of CRM records does the API deal with, and how do I get them in and out?**

There are four CRM object types: accounts, contacts, deals and leads. The Revenue Accelerator API reference in the Zoom plugin (anthropics/knowledge-work-plugins) gives each type its own path:

```
/zra/crm/accounts
/zra/crm/contacts
/zra/crm/deals
/zra/crm/leads
```

The two methods behave the same way on every one of these paths. A GET request retrieves the records of that type, and a POST request bulk imports them. Loading your contacts is therefore `POST /zra/crm/contacts`, and reading them back is `GET /zra/crm/contacts`. All four paths are relative to the base URL `https://api.zoom.us/v2`.